**The noise band of one sweep run**

Noise in a Claude API effort sweep covers small gaps seen on a single run: a task or two of pass rate, or a few cents of mean cost, between `output_config.effort` levels. Such gaps do not establish a winner. Repeat trials at the settings in contention are the remedy, and because the extra runs are billed too, they should be proposed along with their cost.